**How to collect the details for an Enterprise Frontier Safeguards application**

Enterprise Frontier Safeguards (EFS) is in beta and requires Anthropic's approval. On Claude Platform, Claude Platform on AWS and Claude Models on Google Cloud (Anthropic managed), you apply in Anthropic's Verification Portal. Other teams hold most of the answers, so send your requests early.

1. **Prepare your own identity check.** If you haven't verified your identity in the portal, have a government ID and a selfie ready.
2. **Ask Legal** for the company's legal name and addresses, its registration country, number and date, and the majority owner along with any record of ownership.
3. **Ask Finance** for at least one publicly available figure and where it comes from. Revenue, valuation, funding raised or number of employees will do.
4. **Ask cloud admins** for the IDs of your other Claude organizations, AWS accounts, Google Cloud projects and Azure subscriptions that use Claude. Google Cloud projects are identified by project number.
5. **Ask Product** whether people outside the company use a product built on Claude and whether they can prompt the model. Get a link to the product and a short description.
6. **Ask Security** to name a contact who is reachable 24/7. On Claude Platform, that person has to be on your email domain.

While you talk to the cloud admins, settle how each cloud account is used. When you link an account in the application, the portal can ask whether it serves internal use or customer use, and a later change to that answer can take a support request.

Public bodies and universities follow a different list, with some items added and others skipped.